The plugin-dev hook-development skill shows two direct tests for a Claude Code command hook, a hook that executes a bash command. The first pipes sample JSON into the script and prints the exit code from `$?`; `${CLAUDE_PLUGIN_ROOT}` is the plugin directory. The second captures the hook's output and passes it to `jq` to confirm that it is valid JSON.

```bash
echo '{"tool_name": "Write", "tool_input": {"file_path": "/test"}}' | \
  bash ${CLAUDE_PLUGIN_ROOT}/scripts/validate.sh

echo "Exit code: $?"
```

```bash
output=$(./your-hook.sh < test-input.json)
echo "$output" | jq .
```